# Code review: a Claude Messages API script ported from Amazon Bedrock to Microsoft Foundry

The change under review moves a curl call for Claude Opus 5.5 from Amazon Bedrock to Microsoft Foundry. The submitted version:

```bash
curl https://$ANTHROPIC_FOUNDRY_RESOURCE.services.ai.azure.com/v1/messages \
    -H 'Content-Type: application/json' \
    -H "Authorization: Bearer $ANTHROPIC_FOUNDRY_API_KEY" \
    --max-time 600 \
    -d '{
          "max_tokens": 1024,
          "messages": [{"content": "Hello, world", "role": "user"}],
          "model": "anthropic.claude-opus-5-5"
        }'
```

**Comment 1, path.** The host is right, with the Foundry resource as the subdomain of `services.ai.azure.com`. The path is missing a segment. On Foundry the POST goes to `/anthropic/v1/messages`.

**Comment 2, credentials.** Anthropic's Foundry example sends the key in an `api-key` header, so please replace the `Authorization` line with `-H "api-key: $ANTHROPIC_FOUNDRY_API_KEY"`.

**Comment 3, version.** The API version was dropped during the port. Both the Bedrock and Foundry requests carry it as an HTTP header next to `Content-Type: application/json`. Restore `anthropic-version: 2026-10-21`.

**Comment 4, model ID.** The value `anthropic.claude-opus-5-5` is the Bedrock form. The Foundry request still names the model in the JSON body, but with the plain ID `claude-opus-5-5` and no `anthropic.` prefix.

The version to merge, with all four comments applied:

```bash
curl https://$ANTHROPIC_FOUNDRY_RESOURCE.services.ai.azure.com/anthropic/v1/messages \
    -H 'Content-Type: application/json' \
    -H 'anthropic-version: 2026-10-21' \
    -H "api-key: $ANTHROPIC_FOUNDRY_API_KEY" \
    --max-time 600 \
    -d '{
          "max_tokens": 1024,
          "messages": [{"content": "Hello, world", "role": "user"}],
          "model": "claude-opus-5-5"
        }'
```